A marketing coordinator named Tomás opens a PowerPoint deck in his browser on a borrowed laptop and looks for a way to talk to Claude out loud. Yesterday, on his own computer, he spoke his prompts without trouble. The difference is where PowerPoint is running. Dictation, the speech-to-prompt feature of Claude for M365, requires the desktop version of Excel, PowerPoint, Word, or Outlook. Office on the web does not offer it, because an add-in hosted in a browser cannot access the microphone. To speak prompts to Claude again, Tomás needs to open the deck in desktop PowerPoint; his organization must also use direct Claude authentication. If he has to stay in the browser, he can use the operating system's built-in dictation or the dictation feature of the Office application.